**`actor_ids[]`, `context_windows[]`, and other renamed parameters**

`actor_ids[]` in the Usage and Cost Analytics API (beta) replaces the legacy Usage and Cost API's `account_ids[]` and `service_account_ids[]`, taking the same tagged IDs. `group_by[]=actor` or `actor_type` replaces grouping by `account_id` or `service_account_id`; read `actor.user_id` or `actor.service_account_id`. `context_windows[]` replaces `context_window[]`. The cost report's `group_by[]=description` and its `description` string are gone. Group instead by any of `model`, `cost_type`, `token_type`, `context_window`, `service_tier`, `inference_geo`, and `speed`, all of which fit in one request.